The new projects experience supplies the exception to a coverage gap in the Compliance API. In general, the remote session list that Claude Enterprise organizations use does not return most runs of Claude Code cloud scheduled tasks. When a run belongs to a project in the new projects experience, the list can return it. Seeing such a run does not mean that the list covers those tasks fully, since most of their other runs remain absent.